`channelsEnabled` and `allowedChannelPlugins` are managed-only Claude Code keys that work as a pair. `channelsEnabled` allows channels for the organization. `allowedChannelPlugins` is the allowlist of channel plugins that may push messages; when set, it replaces the default Anthropic allowlist, and it requires `channelsEnabled: true`. Both are ignored in user or project settings files.

```json
{
  "channelsEnabled": true
}
```